**Recovering when the session stays idle after `retries_exhausted`**

*Our Managed Agents session uses workflow runs. It hit `retries_exhausted` and hasn't moved since. What are the recovery steps?*

Start with the `session.error` event that came before the idle. In Claude Managed Agents (beta), `retries_exhausted` means the agent's turn failed, either because retries ran out or because the error couldn't be retried, as with a billing failure. Read that error and fix its cause.

After the fix you have two options. You can send a `user.message` to the session. Or you can read each run's `result` yourself, which `workflow_run.status_ended` carries. These steps apply when the session stays idle. If a run ended and the agent hadn't read its result, the server starts a new turn without your input.